# Validating an External Key in the Claude API

An External Key config in the Claude API points to a key held in the customer's KMS (key management service). To check that config against the KMS, an organization calls the Validate External Key endpoint:

```
POST /v1/organizations/external_keys/{external_key_id}/validate
```

## What happens during the call

Validation is a live test. Anthropic runs an encrypt/decrypt roundtrip against the configured KMS key, meaning that the key is used for an encryption and for the matching decryption. Anthropic waits for the result of that roundtrip for 30 seconds at most.

## The two outcomes

The verdict is carried in the `status` field, which takes one of two values:

- `"success"` means that the encrypt/decrypt roundtrip succeeded.
- `"failure"` means that the roundtrip either failed or timed out. The `error` field gives the message.

A timeout has no status value of its own. A roundtrip that produces no result within the 30 seconds is reported as `"failure"`, the same value used for a roundtrip that fails outright.

## The response object

Three fields make up the response. The `type` field identifies the object and is always `"external_key_validation"`. The `status` field holds one of the two values above. The `error` field is either a string or null: it contains an error message when `status` is `failure`, and it is null in every other case. A passing validation therefore has this shape:

```json
{
  "error": null,
  "status": "success",
  "type": "external_key_validation"
}
```